/aged-payables and /aged-receivables are two commands in the Arfiti plugin for Claude, and both use format_aging.py. /aged-payables presents the server's AP (accounts payable) aging with certification, vendors overdue by 1+ days, amounts coming due, credits and, optionally, days payables outstanding over the real period. /aged-receivables presents the server's AR (accounts receivable) aging with certification, overdue (1+ days) figures, credits, optional days sales outstanding over the real period and labelled example follow-up.